**Q: What is premature scaling, and why would AI coding tools make it worse?**

Anthropic's Founder's Playbook for AI-native startups defines premature scaling as committing to a product path before you have validated that the path is worth committing to. The guide calls it a long-standing startup killer and says AI has made the trap dramatically easier to fall into without noticing. Its explanation is that an agentic coding assistant will generate, test, debug, and refactor a codebase around a fundamentally flawed premise with the same enthusiasm it brings to a great idea. The guide's "prime directive" for the Idea stage, the research phase before building, is keeping your sense-making ahead of your building.